**Q: I figured the state license features in nCino Mortgage Admin MCP apply only to individual loan officers. Is that so?**

No, they extend to organizations too. The Claude marketplace listing for nCino Mortgage Admin MCP shows state license tools for both. For loan officers, the names use create, get and list:

```
ncino_mortgage_create_loan_officer_state_license
ncino_mortgage_get_loan_officer_state_license
ncino_mortgage_list_loan_officer_state_licenses
```

For organizations, the names use create and get:

```
ncino_mortgage_create_organization_state_license
ncino_mortgage_get_organization_state_license
```

Note the plural ending on `ncino_mortgage_list_loan_officer_state_licenses`; the other four names end in the singular `state_license`.